# Troubleshooting: a listener does nothing in the Claude Agent SDK email-agent demo

Listeners in the email-agent demo (anthropics/claude-agent-sdk-demos) are TypeScript files that run a `handler` when an event occurs. Most failures are logged while the application keeps running, so the console output is the first place to look.

**The log says "Invalid listener … missing config or handler".** The demo loads each file with `await import(filePath)` and then checks for both exports. A file that lacks `config` or `handler` is reported as invalid and skipped. Add the missing export.

**The log says "Failed to load …".** The import itself threw an error. The loader records it and carries on with the remaining listener files, so only this one is absent.

**The log says "Listener … failed".** The file loaded, but its handler threw. `ListenersManager.checkEvent()`, the method that runs listeners for an event, puts a try-catch around `listener.handler(data, context)` and logs the error. The other listeners still run and the email sync does not fail, which explains why mail keeps arriving normally while one listener is broken.

**A `scheduled_time` listener never runs.** Setting that event is not enough, because a cron scheduler has to trigger it. Check three things:

1. A `{ listenerId, cron }` mapping exists. Cron expressions are held apart from the listener, in a config file or database for example.
2. The mapping points to a listener that exists and whose `config.event` is `"scheduled_time"`. `CronScheduler` in `ccsdk/cron-scheduler.ts`, which uses `node-cron`, creates no job otherwise.
3. The job was not ended by `stopJob(listenerId)`, which stops one job, or by `stopAll()`, which stops them all.

A healthy job logs "Running scheduled listener" and calls `manager.checkEvent("scheduled_time", { timestamp: new Date(), cron: schedule.cron })`.